Ingrid, a researcher maintaining simulation code, has settled on the Claude model she likes for this work. Each time she opens Claude Code she changes to it by hand before typing her first request, and some days she forgets until halfway through.

Claude Code offers two ways to choose. To switch models from inside a session, she types:

```
/model
```

This opens the model picker. To get the same model in every session, she sets a default model in `.claude/settings.json`, the Claude Code settings file. That removes her daily ritual, and the `/model` picker remains the way to switch when she wants a different model for a particular task.